**Q: Porting a service from the Messages API to Managed Agents. Does our fallback credit redemption code come along?**

It doesn't. Fallback credit, the beta feature (`fallback-credit-2026-07-01`) in which a refusal returns a token that makes a retry on another Claude model cheaper, exists only on the Messages API. An application built on Managed Agents can't redeem a fallback credit token, so the code that reads `fallback_credit_token` from `stop_details` and resends it has no role there. For Managed Agents, handle the refused turn the way Anthropic's "Refusals and fallback" guidance describes. Any traffic you leave on the Messages API can keep redeeming tokens as before.